# Questions about custom command files and skills in the Claude Agent SDK

**My project has Markdown files in `.claude/commands/`. What are they to the SDK?**
They are custom command files. Each is a flat Markdown file, and its filename becomes a command name that you run by sending `/<name>` in a prompt.

**Should new commands be written that way?**
Write them as skills. Custom command files are the older form with the same behavior, and skills are the recommended successor. A skill is a directory that contains a `SKILL.md` file, such as `.claude/skills/security-check/SKILL.md`.

**Does a skill need an extra step to become a command?**
No. The name of a user-invocable skill joins the command surface automatically, and dispatching `/security-check` works just as running a built-in does.

**What else can answer to `/<name>`?**
There are four kinds in total. Besides command files and your own skills, Claude Code includes bundled skills such as `/code-review`, which are prompt artifacts, and built-in commands such as `/compact`, which execute logic coded into the Claude Code process that the SDK runs.

**Who may invoke a skill?**
You and Claude both can by default. The skill's frontmatter can restrict either path.

**After I set `user-invocable: false`, the skill vanished from my startup logs. Did it break?**
It still loads, and it remains available to Claude. The `system/init` message near the start of the stream has two relevant fields, the `skills` array and the `slash_commands` list, and a skill with `user-invocable: false` in its frontmatter is omitted from both. This holds for the TypeScript and Python SDKs alike.